**Q: I just set up the law-student plugin from Anthropic's claude-for-legal repo, and there are a bunch of skills. When is `session` the right one, and is there wording it's supposed to respond to?**

Use the `session` skill when you want to drill a fixed number of questions and have your study plan adapt to the results. Its description lists trigger phrases such as "run me 10 questions on [subject]", "do a session on [subject]" and "let's do 5 cards on [subject]". So a request like "run me 10 questions on Evidence" fits the skill's intended use. The set count and the adapting plan are what define the case that it is written for.